**The two-hop token exchange for AKS pods using Entra Workload Identity**

A pod on Azure Kubernetes Service (AKS) that reaches the Claude API through Microsoft Entra ID passes through two exchanges. Kubernetes projects a service account token into the pod at the path stored in `AZURE_FEDERATED_TOKEN_FILE`. In the first hop, the pod presents that token to Entra's token endpoint as a federated `client_credentials` assertion and receives an Entra access token. In the second hop, the Entra token goes to Anthropic's `POST /v1/oauth/token`, which returns an Anthropic access token.

The first hop is a form-encoded POST to `https://login.microsoftonline.com/{AZURE_TENANT_ID}/oauth2/v2.0/token` with five fields:

| Field | Value |
|---|---|
| `client_id` | the value of `AZURE_CLIENT_ID`, the managed identity's client ID |
| `grant_type` | `client_credentials` |
| `scope` | `api://<APP_ID>/.default`, where `<APP_ID>` is the audience app registration's client ID |
| `client_assertion_type` | `urn:ietf:params:oauth:client-assertion-type:jwt-bearer` |
| `client_assertion` | the contents of the projected token file |

The Entra token is the `access_token` field of the JSON response.

The Anthropic SDK performs the second hop and the refresh loop once it has a way to obtain the Entra token. The option is named differently per language:

- Python: `identity_token_provider`
- TypeScript: `identityTokenProvider`
- PHP: `identityProvider`
- C#: `IdentityTokenProvider`
- Go: `option.WithFederationTokenProvider()`
- Java: `IdentityTokenConfig`
- Rust: `.identity_token()`

Where the option accepts a token provider, the SDK invokes it anew on every refresh.

Workloads that already depend on the Azure Identity client library can skip writing the first hop. `DefaultAzureCredential` with the scope `api://<APP_ID>/.default` reads `AZURE_FEDERATED_TOKEN_FILE`, `AZURE_CLIENT_ID` and `AZURE_TENANT_ID`, handles the Entra exchange, and yields a token to supply through the same SDK option.